**Q: What changes in `/deploy-checklist` once source control or CI/CD is connected?**

The skill has Claude gather some of the evidence itself. In the Engineering plugin of Anthropic's knowledge-work-plugins repository, the deploy-checklist skill gives separate instructions for each connector. With a source control connector available, it tells Claude to pull the release diff and the list of changes, and to verify that all pull requests (PRs) are approved and merged. With a CI/CD connector available, it tells Claude to check build and test status automatically and to verify that the pipeline is green before the deploy. These steps apply only when the matching connector is connected; the plugin's commands also work standalone from your own input.